Outliner is a plugin listed in the Claude marketplace. It brings six Apple apps into Claude: Notes, Reminders, Calendar, Contacts, Messages and Mail. The plugin works through Outliner Pro running on the user's Mac, so Outliner Pro is the link between those apps and Claude.